# Troubleshooting: a name is wrong in a Claude Team or Enterprise organization

A Claude Team or Enterprise plan involves two kinds of names, and they are fixed in different places by different people. The team name belongs to the plan, and the full name belongs to an individual user.

**Symptom: the team still carries an old or misspelled name.**
An Owner can correct this. The Owner goes to Organization settings > Organization, clicks "Update" below the current team name, types the replacement and clicks "Save."

**Symptom: a member's name is wrong and you cannot find a way to edit it.**
This is expected. Claude Team and Enterprise plans offer no way to change another user's name on their behalf. Ask the member to make the edit from their own account with these steps:

1. Log in to the Claude account.
2. Open Settings > General.
3. Change the text in the "Full name" field.
4. Click "Save changes."

**Symptom: you want to check who is on the team before asking people to fix their names.**
Admins and Owners can see a list of every member of the team under Organization settings > Organization.

The two settings areas are easy to confuse. Organization settings > Organization holds the team name and the member list, and the team name is confirmed with "Save." Settings > General holds a user's own "Full name" field, and that edit is confirmed with "Save changes."